Mei runs a small design studio and uses an assistant connected to a Model Context Protocol (MCP) server that fetches files from her cloud storage provider. She asks the developer who sees her sign-in and whether she must approve access for every request.

The developer follows the external authorization pattern in MCP version 2026-07-28, which uses URL mode elicitation, a server's request that the user visit a web address. Mei completes the OAuth flow directly with the storage provider's authorization server, and that server redirects back to the MCP server.

The MCP server then securely stores the provider's tokens, bound to Mei's identity. Later MCP requests can use those stored tokens to call the provider's API. The tokens stay on the server side: an MCP server MUST NOT transmit credentials obtained through URL mode elicitation to the MCP client.